Credit and attribution, a contact for support or questions, marketplace display and community recognition are the reasons a Claude Code plugin records who made it. That information can be a single string, as below, or an object in which `name` is required while `email` and `url` are optional. Both forms, per the manifest reference in Anthropic's plugin-dev plugin, belong to the `author` field of `plugin.json`.

```json
{
  "author": "Jane Developer <jane@example.com> (https://janedeveloper.com)"
}
```